Someone has spent a weekend writing up an idea for a new notebook, and the reviewer handling it can see it doesn't fit. She needs to say no clearly without making the author feel brushed off. The `review-issue` command in Anthropic's claude-cookbooks GitHub repository (`.claude/commands/review-issue.md`), which has Claude draft replies to issues, addresses this case in its Response Tone Guidelines. One line reads "Be direct but not dismissive when declining proposals", and the next reads "Provide actionable next steps when possible".

A draft that follows both lines states the decline plainly and leaves the author with something to do. The command's example decline shows the pattern: it says the cookbooks focus on Claude's native API capabilities, lists three questions for the author to consider, and offers to reconsider a proposal reframed around them.